**Questions and answers for newcomers to the Zoom plugin's Linux Video SDK skill**

*What is the skill, and where is it?*
Named `video-sdk/linux`, it lives at `partner-built/zoom-plugin/skills/video-sdk/linux/SKILL.md` in the GitHub repository anthropics/knowledge-work-plugins. It guides Claude on Zoom Video SDK development for Linux: headless C++ bots, raw audio/video capture and injection, Qt/GTK interfaces and Docker. The skill is marked `user-invocable: false`, and its triggers are "linux video sdk", "zoom linux", "raw data linux", "qt zoom", "gtk zoom" and "virtual audio linux".

*What should a beginner read first?*
The suggested path has four stops:

1. SDK Architecture Pattern, a universal 3-step pattern for any feature
2. Session Join Pattern
3. Raw Data vs Canvas
4. Raw Video Capture, on YUV420 frames

A separate reference, Singleton Hierarchy, maps SDK navigation in 5 levels.

*Which headers does the quick start include?*
It includes `zoom_video_sdk_api.h`, `zoom_video_sdk_interface.h` and `zoom_video_sdk_delegate_interface.h`, followed by the macro `USING_ZOOM_VIDEO_SDK_NAMESPACE`.

*In what order are the main calls made?*
Creation, initialization, delegate registration and joining happen in that order:

```cpp
IZoomVideoSDK* sdk = CreateZoomVideoSDKObj();
sdk->initialize(init_params);
sdk->addListener(myDelegate);
IZoomVideoSDKSession* session = sdk->joinSession(ctx);
```

In this outline `init_params` is a `ZoomVideoSDKInitParams` and `ctx` is a `ZoomVideoSDKSessionContext`, each filled in before its call.

*What goes into `init_params`?*
The quick start sets `domain = "https://zoom.us"`, `enableLog = true` and a `logFilePrefix`, which is "bot" in the example. It assigns `ZoomVideoSDKRawDataMemoryModeHeap` to each of `videoRawDataMemoryMode`, `shareRawDataMemoryMode` and `audioRawDataMemoryMode`.